Noura maintains an internal MCP server for a logistics team and wants to try login protection on something tiny before touching the real code. She needs a minimal target where any failure clearly comes from the token and not from business logic.

The example servers in the Model Context Protocol authorization tutorial for protocol version 2026-07-28 fit this need. They exist in TypeScript, Python and C#, and each protects an MCP server with exactly one tool, `add`, which adds two numbers. Each server runs at `http://localhost:3000/mcp`, requires the `mcp:tools` scope, and accepts JWT access tokens signed with RS256. A scope is a named permission carried in the token.

To test, Noura defines `mcp:tools` on her authorization server (the service that logs users in and issues tokens), obtains an RS256-signed JWT with that scope, and calls `add` at the localhost URL.